**We run on Claude Platform on AWS. To stop a self-hosted work item, I still hit api.anthropic.com with a bearer key, correct?**

Not on AWS. There the beta Stop Work endpoint has a regional host, and the request is signed with your AWS credentials:

```bash
curl https://aws-external-anthropic.$AWS_REGION.api.aws/v1/environments/$ENVIRONMENT_ID/work/$WORK_ID/stop \
    -H 'Content-Type: application/json' \
    -H 'anthropic-version: 2026-10-21' \
    -H 'anthropic-beta: managed-agents-2026-04-01' \
    --aws-sigv4 "aws:amz:$AWS_REGION:aws-external-anthropic" \
    --user "$AWS_ACCESS_KEY_ID:$AWS_SECRET_ACCESS_KEY" \
    -H "x-amz-security-token: $AWS_SESSION_TOKEN" \
    -H "anthropic-workspace-id: $ANTHROPIC_AWS_WORKSPACE_ID" \
    -d '{}'
```

The `--aws-sigv4` and `--user` options make curl sign the call with your access key ID and secret access key. Two extra headers go along: `x-amz-security-token` carries the session token, and `anthropic-workspace-id` carries the workspace ID. `$AWS_REGION` appears in both the hostname and the signing string.